**Three misconceptions about prompting Claude for distinctive web interfaces**

*"A model that builds good applications needs no design guidance."* Claude Opus 4.5 and Claude Opus 4.6 build complex, real-world web applications with strong frontend design. Left without direction, however, models can fall back on generic patterns, and users call the resulting look "AI slop." Anthropic provides a sample system prompt snippet, wrapped in `<frontend_aesthetics>` XML tags, to encourage more creative results.

*"A design prompt should describe only what is wanted."* The sample snippet starts with the problem and addresses Claude directly:

```text
<frontend_aesthetics>
You tend to converge toward generic, "on distribution" outputs. In frontend design, this
creates what users call the "AI slop" aesthetic. Avoid this: make creative, distinctive
frontends that surprise and delight.
```

After that opening come two lists. The first, headed "Focus on," covers typography, color and theme, motion, and backgrounds. The second names generic AI-generated aesthetics to avoid.

*"Banning a few common fonts is enough."* The avoid list does name Inter, Roboto, Arial and system fonts as overused, and the typography item asks for fonts that are beautiful, unique and interesting. The snippet goes further in its closing paragraph, where it tells Claude that it still converges on common choices across generations and offers Space Grotesk as the example. That paragraph also asks for variation between light and dark themes, different fonts and different aesthetics.

Fonts are only one part of the avoid list, which also rules out predictable layouts and component patterns and cookie-cutter design that lacks context-specific character. Backgrounds get their own instruction: create atmosphere and depth instead of defaulting to solid colors, by layering CSS gradients, using geometric patterns, or adding contextual effects that suit the overall aesthetic.